**Q: Is skill scanning in Claude Enterprise all or nothing, or can I decide which groups of people it covers?**

Both levels exist. Turning on skill and plugin scanning in organization settings applies the check for malicious third-party skills and plugins across your whole organization. If your organization uses custom roles, you can further define who it applies to. While creating or editing a custom role, turn on the **Skill and plugin security scanning** capability for each role that should have access to skill scanning. The organization-wide switch has the same name and is on the "Policy" tab of **Organization settings > Plugins & skills**.